Staring at terminal output from a setup test, the author of a garden-planning assistant on Claude Fable 5.1 wants to know what counts as a pass.

The test is the `drop_block_probe.py` self-test for preserved thinking, the mechanism that binds a `thinking` block to the conversation that produced it. The probe sends the `thinking-binding-controls-2026-08-01` beta, and the field to read in each response is `input_transformations`.

The honest turn-two replay, with nothing altered, should show an empty list:

```text
input_transformations: []
```

The replay whose first user message was edited should show exactly one entry:

```text
{"type": "thinking_dropped", ...}   with   reason: "prefix_binding_mismatch"
```

A pass needs both results. No drop on the edited replay means the check is not running, and a drop on the honest replay means something in the path already edits the history. Either outcome is a reason to stop.